`seenEventIds.add(...)` does two jobs in the loop that tails a Claude Managed Agents session with the Anthropic Java SDK (beta). For an id that is new, it stores the id and the event is processed. For an id that the `HashSet<String>` already holds, the negated check passes and `continue` skips the event.

```java
for (var event : stream) {
    Optional<Map<String, JsonValue>> obj = event._json().orElseThrow().asObject();
    if (!seenEventIds.add(obj.orElseThrow().get("id").asStringOrThrow())) continue;
    // handle the event
}
```

The set starts out filled with the ids of listed past events, and `stream` comes from `streamStreaming(session.id())`. Direct iteration needs Java SDK 3.3.0+.